Drivers talk to a hands-free assistant that uses the Claude API to check charging stations. The team logs the moment Claude emits anything, and the logs look fast because a station-lookup tool call comes out early. Drivers, meanwhile, sit in silence.

For a voice turn, or for a chat that streams, the wait that usually matters is time to first visible output (TTFT), which in general ends when the first text or tool call appears, after any thinking. Voice narrows that definition: only the first text counts, because a tool call isn't speech. The team should stop its timer at the first text the assistant can say aloud, even when a lookup comes before it. A streaming text chat in the companion app can keep the general definition.